Each `fallbacks` entry is layered onto the original request to build its attempt, and nothing is inherited from earlier attempts. In this Claude API beta, server-side fallback, the fields `messages`, `system`, `tools`, `tool_choice` and the rest carry over unchanged, and the request's `service_tier` is used every time. An attempt's `max_tokens` caps the output of that attempt alone. A stream that spans more than one attempt can therefore total more output than that cap.